After seeing the morning numbers refresh at a stable link, a maintenance planner assumes that every summary page from Claude for Manufacturing now behaves the same way. It does not. The plugin publishes exactly two live dashboards per site to the Claude artifact store and updates them in place: `<Site>: Operations Command Center` and `<Site>: Quality Register`. Its `live-dashboard.md` file says that every other command-center page stays what `command-center.md` describes, which is "a page offered in the conversation, with its placement line." So when the planner gets any other command-center page from the plugin, it arrives in the chat along with the placement line that `command-center.md` calls for. It does not become a third dashboard updated in place.